**How long and how often a refusal's credit can be redeemed**

After a Claude API refusal, a developer using the fallback credit beta has 5 minutes to redeem, and can do so repeatedly in that window unless the request came from a message thread, which allows one use. Going past the time or use limit yields a 400 error or the reason `expired`. Redemption must also happen in the organization and workspace that received the refusal, otherwise the result is a 400 error, `wrong_organization` or `wrong_workspace`. These rules govern the value in `stop_details.fallback_credit_token`.